Dele is preparing a Linux server that his robotics team reaches over SSH, and he wants a quick yes or no on whether Claude's shell commands can be contained there before he finishes the setup.

The sandbox for Claude Desktop Code sessions needs `bubblewrap` and `socat` on Linux. With only `bubblewrap` installed, he signs in as a user who runs sessions (not as root, and not through `su` or `sudo`) and runs:

```bash
bwrap --unshare-user --unshare-net --dev-bind / / /bin/true
echo $?
```

The second command prints the exit status of the first. If every run exits with status 0, Dele installs `socat`; on Ubuntu 24.04 and later he looks at AppArmor first, since it can block the sandbox even with both packages present. If any run exits with another status, he leaves `socat` off that machine and looks for what keeps `bubblewrap` from starting.